Zocdoc appears in the Claude marketplace as a plugin for finding and booking medical care. Its listing sums up the plugin in one line: "Find in-network doctors, see ratings from real patients, and book instantly." Those three activities, namely searching for doctors, reading patient ratings and making the appointment, all happen from within Claude once a user has added the plugin.